Anthropic's Enterprise AI Transformation Guide for Life Sciences states that AI meeting the definition of a medical device requires FDA clearance or approval before deployment. This includes software as a medical device, abbreviated SaMD. The guide also addresses organizations whose first AI applications don't qualify as devices: it advises them to plan their governance with future FDA oversight in mind anyway.